**What is Lazy AI, and do I need to know how to code to use it?**

Lazy AI is a platform that uses Anthropic's Claude to lower the barrier to entry for web development. It automates complex tasks such as cloud deployment and code generation, so a user can build a functional web application by describing it in simple conversational prompts. According to Anthropic's case study on the company, Lazy AI wanted app creation to reach a broader audience, including people with limited technical skills. Coding experience is therefore not meant to be a prerequisite: the platform takes on the deployment and code-writing steps.